**Starting permission mode for `claude --bg` and `claude agents`**

`claude --bg`, and `claude agents` started in a shell, dispatch new Claude Code background sessions, which are conversations that run without an attached terminal. Such a session starts in the permission mode that a new `claude` session in that directory would use. There is one exception: if you opened agent view with dispatch defaults, meaning flags such as `--permission-mode` passed to `claude agents`, sessions dispatched from that view follow those defaults. Agent view is in research preview.